**Retrieving one day's activity per project**

To see how much activity each project in an organization had on a particular day, a developer can use the Claude API's beta organization analytics. The request is a GET to the projects path under organization analytics:

```
GET /v1/organizations/analytics/projects
```

Its results are split into pages, and a caller moves from one page to the following one by means of a cursor, an approach known as cursor-based pagination. Anthropic's API reference names this operation Get Project Usage.